**Language ID -1 in `SetTranslationLanguage()`**

Language ID -1 is the value that disables translation in the Windows Zoom Meeting SDK, according to the captions guide in the Zoom plugin (anthropics/knowledge-work-plugins). It names no language, unlike IDs such as 0 for English or 1 for Chinese (Simplified). After an app sets the translation language to -1, it receives closed captions without translation. In this call, `g_captionController` is the meeting's `IClosedCaptionController*`.

```cpp
SDKError err = g_captionController->SetTranslationLanguage(-1);
```